Mei added explanatory text to her support-article chunks, and her retrieval test suddenly reported almost no hits. The results looked right by eye, but the stored text no longer equaled her answer key.

The Python evaluation code in the Claude Cookbook contextual retrieval guide (September 13, 2024) handles this. A "golden chunk", the passage expected for a query, counts as retrieved only on an exact match after whitespace is stripped. The comparison uses `original_content` from the result's metadata when that key is present and falls back to `content` otherwise:

```python
retrieved_content = (
    doc["metadata"]
    .get("original_content", doc["metadata"].get("content", ""))
    .strip()
)
if retrieved_content == golden_content:
    chunks_found += 1
    break
```

Mei's fix is to keep each chunk's untouched text under `original_content` in its metadata. Because the match is exact, a paraphrased or partly overlapping chunk earns no credit, and only leading and trailing whitespace is ignored.